A veterinary clinic software vendor has one sprint to move its appointment-notes service from Claude Opus 5.5 to Claude Opus 5.6, and the lead engineer needs a list of tickets. Eight changes can break code written for Claude Opus 5.5, so each one becomes a ticket:

1. 30-day data retention is required, except for eligible organizations.
2. Editing earlier turns returns an error by default.
3. Structured outputs gain a stop reason for rare schema mismatches.
4. Most nonstandard schema keywords return an error.
5. Computer use on Amazon Bedrock requires the toolset.
6. Some MCP server names return an error.
7. Fast mode requests can return an error.
8. Extended batch output isn't available.

The Claude Opus 5.6 migration guide covers the code updates. A team on a cloud platform first checks that platform's model ID and setup.